An interactive-fiction publisher gets Claude API access through a reseller. After the reseller began tagging the publisher's requests, one story session logged a failed continuation and then carried on in a different thread. The developer wonders what rescued it.

The tag is a `passthrough` user profile ID, which identifies a company that buys API access from another. When a conversation switches between that ID and any other ID, or no ID, a request to continue its message thread returns a `404` error. The SDK thread helper handles the failure by replaying the conversation in a new thread, which explains the log.

The same switch can also make the API drop earlier thinking blocks and leave them out of token counts. Sending one unchanged `passthrough` ID on every request in the conversation avoids the switch.